**Q: My machine runs X11 and the desktop I care about is display 1. How do I tell the computer use tool which display that is? Does numbering start at 1?**

Use the `display_number` field. On the computer use tool `computer_20241022` in the Claude API beta Messages endpoint (POST `/v1/messages`), `display_number` is the X11 display number for the display, for example 0 or 1. Its minimum is 0, so 0 is a valid value and negative numbers are not. The field is optional and nullable: you can omit it or send null.

```json
{
  "type": "computer_20241022",
  "name": "computer",
  "display_width_px": 1280,
  "display_height_px": 800,
  "display_number": 1
}
```

The width and height in pixels stay required whether or not you set a display number.